# Worked example: rolling out a change to Claude Code server-managed settings

An Owner on a Claude for Teams plan edits the organization's server-managed settings, the policy that Claude Code fetches from Anthropic's servers at startup and polls hourly (Claude for Enterprise has the same feature). The edit changes the `model` key, deletes one variable from `env` and, by mistake, gives `cleanupPeriodDays` an invalid value.

**Testing first.** The Owner validates the change on a test machine before rollout:

```bash
claude doctor
```

For delivery problems, `claude --debug-file <path>` writes a log that can be searched for `Remote settings`.

**Suppose the mistake ships anyway.** The fetch sends `Cache-Control: no-cache` so that HTTP proxies along the way don't return a stale response. Clients on v2.1.169 or later find that part of the payload fails schema validation, surface a validation error and apply every valid setting that remains. In sessions that show the security approval dialog, the dialog considers only the salvaged payload, so an invalid entry that was stripped is neither offered for approval nor executed.

**Sessions already running.** Most updates apply without a restart, but both intended edits are exceptions. The `model` key and the removal of an `env` variable take effect only at the next launch, as does OpenTelemetry exporter configuration.

**The next launch from cache.** A startup using `~/.claude/remote-settings.json` handles invalid entries as the fetch that wrote the file did. The bad `cleanupPeriodDays` value stays in the cached copy and is never applied; an invalid `desktopSessionCleanupPeriodDays` would be treated identically. Other entries that failed validation stay dropped, and keys that fail closed retain their stricter values.